An analytics team at a furniture retailer set up an MCP tunnel in claude.ai some time ago to serve a sales dashboard assistant. Now they want a fresh credential for it. The Owner opens the tunnel's page, looks for the place to create one, and finds no **Connect tokens** section at all.

That missing section is one sign of a research preview tunnel. The others are a **Beta** badge or a **Beta token** on the tunnel's page, and any one of them identifies it.

For a research preview tunnel, the team reads the "Upgrading from research preview" guidance first, before starting the Claude Enterprise procedure for replacing a connect token (the secret that the tunnel client reads at startup). One case differs: if the token leaked, the team responds to the leaked credential instead, even on a research preview tunnel.